**Q: I'm writing the tool-handling branches of my Claude Managed Agents runtime code. Is one branch for approvals enough?**

Plan on two branches, since tool events need two different kinds of handling.

The first covers permission. Any tool-use event whose `evaluated_permission` is `ask` is a paused call, and your client answers it with `user.tool_confirmation` as soon as the event arrives. Left alone, that call waits indefinitely, and without async tools it blocks new messages.

The second covers custom tools. Each `agent.custom_tool_use` event has to be handled by your code as a custom tool call. An approvals-only client never looks at those events, so an agent that has custom tools would find its calls unhandled. Check `evaluated_permission` for the first case and match the event type `agent.custom_tool_use` for the second.